A teacher who codes in his spare time wrote a Python tutoring script for his chemistry students. A student asks about balancing an equation, gets an answer, then types "why did you double the oxygen?" and the reply treats it as a brand-new question. His script calls `query()` from the Python Agent SDK once per message.

That behavior follows from how the SDK's two ways of working with Claude Code differ. `query()` creates a new session by default, handles a single exchange, and manages the connection automatically. `ClaudeSDKClient` reuses the same session, supports multiple exchanges in the same context, and puts the connection under the developer's manual control.

For follow-up questions that refer to earlier answers, he moves the tutor to `ClaudeSDKClient`. In return, his code takes on controlling the connection, which `query()` had handled for him.